**Q: One of our Owners is leaving. I assume the Claude for Government admin API keys she created stop working once she's gone, or at least expire eventually?**

Neither happens. Admin API keys in Claude for Government never expire, and they aren't tied to the person who created them. Her keys keep working after she leaves, including any copy she still holds.

To stop a key, you must revoke it. Do this whenever someone who has a key leaves or changes role, whether or not that person created it. If a tool depends on the key, create a replacement with the same choices under **This key can read**, switch the tool over, confirm that data still arrives, and then revoke the old key.